**Defining a jurisdiction once for every entity in it**

Filing rules gathered for an unlisted state or country should not have to be collected again for each company registered there. Anthropic's entity-compliance skill (claude-for-legal, corporate-legal plugin) saves them as a reusable definition covering every entity in that place, picked up automatically by later `--init` runs and newly added entities. The definition names the `jurisdiction`, classifies it, lists filings with `type`, `due_basis`, `typical_fee` and `notes`, and notes who added it and when. It is stored in the tracker's `custom_jurisdictions` block.

```yaml
    jurisdiction_type: "[US state / Canada province / EU member state / other]"
    added_by: "manual"
    added_date: "[date]"
```